Developers in a newly opened branch office report that Claude Code says `Claude Code may not be enabled for your organization`, at startup or at `/login`, after a 403 while loading managed settings. Aisha, the platform administrator, first suspects their accounts.

Her company runs Claude apps gateway, which serves settings to developers' machines at `/managed/settings`. The gateway's own settings route never answers 403. That status comes from the gateway's `access_control` IP checks, or from a proxy or web application firewall (WAF) in front of it. The developers stay signed in throughout.

Aisha searches the gateway's audit log for `access.denied` at the time of the failure, since an IP-check denial is recorded under that name with its reason. She then corrects the `access_control` lists or the front end, whichever is responsible, and has the developers start `claude` again.